Backpackers ask a gear-weight helper which items to leave at home. Its Python developer wants the verdict and Claude's reasoning printed under separate labels, and has been slicing one long string to tell them apart.

The Claude Messages API already separates them. A response's `content` is a list of blocks, each with a `type`. A thinking block holds Claude's reasoning as a summary when `display` is `"summarized"`, and a text block holds the answer. Loop over the list and match on the type:

```python
client = anthropic.Anthropic()

response = client.messages.create(
    model="claude-opus-5-6",
    max_tokens=16000,
    thinking={"type": "adaptive", "display": "summarized"},
    messages=[{"role": "user", "content": "Trim my 14 kg pack for a three-day summer hike."}],
)

for block in response.content:
    match block.type:
        case "thinking":
            print(f"Thinking: {block.thinking}\n")
        case "text":
            print(f"Answer: {block.text}")
```

The `"thinking"` case reads `block.thinking`, and the `"text"` case reads `block.text`. Matching by type matters because the first block isn't always the answer.